**`auto` sounds like the low-effort choice for tool permissions on Bedrock. Any catches before I leave it on for my Claude Managed Agents setup?**

There are two in Claude Managed Agents on Amazon Bedrock (beta). Under the `auto` permission policy, a tool call can run unapproved, wait for approval, or be denied, and the service can send extra model requests to evaluate a call. The Charges section of AWS's guide to Claude Managed Agents explains how AWS bills those requests.

The other catch involves MCP tools, which come from an Amazon Bedrock AgentCore Gateway. An MCP toolset's policy also covers tools that its gateway adds later. If a tool appears on the gateway next month and the toolset is on `auto`, that tool can run without your approval.